An administrator who wants organization-wide figures for a date range, such as how many people were active, how many seats are assigned, how many invites are pending and what share of seats saw activity, can pull them through the Claude API. Only Claude Enterprise organizations can do so, and the request needs an API key carrying the `read:analytics` scope. The call that supplies these numbers is Get Activity Summaries, at `GET /v1/organizations/analytics/summaries`.